**Q: I finished the Ruby weather server from the MCP server quickstart. How do I point the Ruby client at it?**

Pass the path of the server script as the command-line argument. The Ruby client from the Model Context Protocol (MCP) "Build an MCP client" tutorial lives in `client.rb`, and you launch it through Bundler. For the weather server from the server quickstart, the command looks something like this:

```bash
bundle exec ruby client.rb /path/to/weather-server-ruby/weather.rb
```

Replace `/path/to/` with the directory where your copy of the weather project sits. The argument is required: if you run `client.rb` with nothing after it, the program prints `Usage: ruby client.rb <path_to_server_script>` and exits. The same pattern works for Python (`.py`) and Node.js (`.js`) server scripts.